The `/explore-data` skill in Anthropic's data plugin (anthropics/knowledge-work-plugins) says to understand a table's structure before analyzing any data. It sets five table-level questions:

- How many rows and columns?
- What is the grain (one row per what)?
- What is the primary key? Is it unique?
- When was the data last updated?
- How far back does the data go?

These questions open the "Understand Structure" step of the skill's workflow.